`WithRawResponse` changes what a call in the Anthropic C# SDK gives back. The standard methods deserialize the Claude API's response into a C# class, while a call with this prefix gives access to the status code, the headers and the raw body. It works on a client or on a service.

```csharp
using Anthropic;
using Anthropic.Models.Messages;

AnthropicClient client = new();

MessageCreateParams parameters = new()
{
    MaxTokens = 1024,
    Messages = [new UserMessageParam { Content = "Name three rivers" }],
    Model = Model.ClaudeOpus5_6,
};

var response = await client.WithRawResponse.Messages.Create(parameters);
var statusCode = response.StatusCode;
var headers = response.Headers;
```